A junior developer at a logistics firm has been asked to make the team's shipment-tracking tools reject callers who aren't logged in. His editor shows an empty `server.py`, and he can't tell which modules hold the pieces he needs.

With the Model Context Protocol (MCP) Python SDK, a server that validates access tokens draws four names from three modules:

```python
from mcp.server import MCPServer
from mcp.server.auth.provider import AccessToken, TokenVerifier
from mcp.server.auth.settings import AuthSettings
```

`MCPServer` in `mcp.server` is the server itself. `TokenVerifier` is the class he subclasses to check tokens, and `AccessToken` is what his check returns for a valid token; both live in `mcp.server.auth.provider`. `AuthSettings`, from `mcp.server.auth.settings`, holds the issuer URL, the server URL and the required scopes that he passes to `MCPServer` as `auth`.